**Seeing a Claude Tag credential's auth type and header name**

The kind of authentication and the header name for a Claude Tag Bundle credential are visible when you retrieve it, while the secret is not. In Anthropic's sample response, the header entry carries only `"name": "Authorization"`, with nothing for its value, and the auth type reads `"bearer"`. Together they form `{"headers": [{"name": "Authorization"}], "type": "bearer"}`, the `auth` object in the example for the Claude API's beta Get Bundle Credential endpoint.